Claude Code may stop for spending reasons with `Credit balance is too low`, `This request exceeds your group's budget`, `You've hit your monthly spend limit` or `Usage credits required for 1M context`. It may throttle with `Request rejected (429)` or `Server is temporarily limiting requests`, the latter despite naming the server. It may also report `You've hit your Sonnet limit`, `You've hit your Opus limit`, `You've hit your weekly limit` or `You've hit your session limit`. Each of these is classed as a usage limit error.